A product manager at an online tutoring company is scoping a Linux bot. She wants it to record lessons, produce transcripts, post chat messages and perhaps stream a class live, and she asks her engineer whether these are separate projects with separate designs.

The engineer answers from the Video SDK Linux guide in the Zoom plugin, part of Anthropic's knowledge-work-plugins repository. According to that guide, one three-step pattern covers them: get a helper, implement a delegate (a class that receives callbacks), then subscribe and use. The guide lists the features the pattern applies to: video subscription, audio processing, screen sharing, raw data capture, raw data injection through virtual devices, recording, live streaming, transcription, commands and chat. Recording, transcription, chat and live streaming are all on that list, so her four wishes share the same structure in the Zoom Video SDK.